A label rule in Inference hooks for Claude Enterprise (beta file checks) has the AI security server allow or deny uploads by their Microsoft Purview sensitivity labels. Its reach is limited to catching mistakes. The label is merely text inside the file, so whoever can edit the file can alter or strip it, and a member determined to get around the rule can do so. Finding no label should never be the sole reason to allow a file. Test the rule with files the organization has labeled before depending on it.